Sending `cache-diagnosis-2026-04-07`, the beta header for cache diagnostics on the Claude API, had a new effect on responses as of September 18, 2026: the `diagnostics` field was always present. If the request included no `diagnostics` object, the field's value was `null`, where earlier responses had left the field out. On September 23, 2026, cache diagnostics left beta and the always-present field extended to all `POST /v1/messages` responses.